**Header-only injection: the reason and the limit**

Header-only injection, set through `injection_location` on a vault credential in Claude Managed Agents (beta), keeps the real key out of request bodies. Bodies are often built from content the agent reads, so a key placed there is more exposed. The setting governs placement, not use. Code in the sandbox can still apply the key on every host the credential allows, and the agent can do anything the key permits. Grant the key only the permissions the agent needs, at the service that issued it.